A developer is moving a travel-itinerary assistant from direct Messages API calls to Managed Agents on Claude Platform. The old code had a setting that let Claude reason through flight and hotel combinations before replying, and the developer cannot find where that setting belongs in the agent definition.

There is nowhere to put it, and nothing is lost by leaving it out. The setting in question is thinking, Claude's ability to work through a problem before it answers. In Managed Agents, thinking is always on. Managed Agents sets the thinking configuration itself, and the agent definition has no `thinking` field. This differs from the Messages API, where a request can carry a `thinking` parameter, and where `thinking: {"type": "disabled"}` turns it off on models that accept that value. The itinerary agent gets thinking without any configuration from the developer.